**Deleting an org invite via the Claude API: where does the invite ID go?**

It goes in the URL path. The Delete Invite endpoint of the Claude API is `DELETE /v1/organizations/invites/{invite_id}`, and `invite_id` is its one path parameter: a string holding the ID of the pending invite to delete. For an invite with the ID `invite_015gWxCN9Hfg2QhZwTK7Mdeu`, the request line reads:

```
DELETE /v1/organizations/invites/invite_015gWxCN9Hfg2QhZwTK7Mdeu
```

In a shell script you can keep the value in a variable and build the URL as `https://api.anthropic.com/v1/organizations/invites/$INVITE_ID`.